A local session transcript that exceeds one response is fetched in pages from the Claude Compliance API. Each response from `GET /v1/compliance/apps/sessions/local/{local_session_id}/messages` holds up to 100 results unless another size between 1 and 1000 is requested with `limit`. Results run from oldest to newest unless `order` is switched from `asc` to `desc`. To continue, copy the response's `next_page` value unchanged into the following request, without trying to decode it, since Anthropic may alter its format without notice. The query parameter that receives this token is `page`.